Shopify, the global e-commerce platform powering millions of merchants, chose Claude after evaluating multiple AI providers, according to Anthropic's "The Enterprise AI Transformation Guide for Retail." The guide gives two reasons for the selection: Claude's reasoning capabilities, and its balance between latency and quality, which the guide describes as critical for real-time merchant interactions.